**I'm new to this and only want Claude to help me find DataCamp courses. I assume I have to log in to a DataCamp account before it can look anything up, right?**

No, catalog access through the DataCamp plugin in the Claude marketplace works with no sign-in required. According to its listing, the plugin gives an AI assistant direct access to DataCamp's full catalog of courses, tutorials, projects and exercises. There are three ways to get at that material: searching by keyword, looking up any course or exercise by its ID, and retrieving summaries on demand. Authentication comes in for a different part of the plugin, the team admin features.